**I'd like to roll out `CLAUDE_CODE_DISABLE_DANGEROUS_RM_TIMEOUT` and a few similar switches to my team via the `env` block in managed settings. Any gotchas?**

That rollout won't take effect. Claude Code reads the following variables from the launch environment only, the environment that exists when `claude` starts, and ignores them in the `env` block of every settings file, managed settings included:

* `CLAUDE_CODE_DISABLE_DANGEROUS_RM_TIMEOUT`
* `CLAUDE_CODE_DISABLE_SUBSTITUTION_RM_PROMPT`
* `CLAUDE_CODE_DISABLE_INLINE_SHELL_RM_PROMPT`
* `CLAUDE_CODE_STRICT_INLINE_SHELL_RM_PROMPT`
* `CLAUDE_CODE_DISABLE_MOUNTED_DRIVE_RM_PROMPT`
* `CLAUDE_CODE_DISABLE_ULTRAREVIEW_TRUST_CHECK`
* `CLAUDE_CODE_DISABLE_UNCHECKED_ACTIONS_ERROR`
* `CLAUDE_CODE_DISABLE_POWERSHELL_CMD_RM_DENY`, which requires Claude Code v2.1.283 or later

Placing them in user, project, or local settings fails the same way. Anyone who needs one has to set it in the shell or job environment that launches Claude Code.